Turning off retries for a single fast mode request to Claude Opus 5.5 takes one chained call in the Anthropic Python SDK:

```python
response = client.with_options(max_retries=0).messages.create(
    model="claude-opus-5-5",
    max_tokens=4096,
    speed="fast",
    messages=[{"role": "user", "content": "Refactor this function"}],
)
```

Any other number changes how often a fast mode `429` error is retried, against a default of up to two. Other SDKs spell the option differently. Rust writes `.max_retries()`, Go `option.WithMaxRetries()`, C# `MaxRetries`, and Java `.maxRetries()`, while PHP and TypeScript share `maxRetries`. The Python name is `max_retries`.